After a bedtime-story app switched to showing Claude's words progressively, the code that inspected HTTP headers stopped working. It used to chain `.asResponse()` onto `client.messages.create()`, and the same chain isn't available on the new streaming call:

```typescript
const stream = client.messages.stream({
  max_tokens: 1024,
  messages: [{ role: "user", content: "Tell a story about an owl." }],
  model: "claude-opus-5-6"
});
```

The difference is the return type. Most methods in the Anthropic TypeScript SDK return an `APIPromise`, the promise type that provides `.asResponse()` for getting the raw `fetch()` `Response`. The `client.messages.stream()` helper returns no `APIPromise`, so `.asResponse()` can't be called on it.

The response headers are still reachable: call `.withResponse()` on the stream, as in `stream.withResponse()`. If only the request ID is needed, read `stream.request_id` in a `text` event handler or after `await stream.finalMessage()`.